**The two stages of a Claude Tag channel removal**

Removal of a Slack channel through the Claude Tag API (beta, Claude Enterprise organizations only) completes in two stages. The channel's settings and Bundle attachments are gone at once. The rest of the data being removed, such as sessions and memory, is deleted in the background. From then on, requests with the channel's ID return `404`. If the removal request itself returns `400`, check the channel removal rules.